**Q: We moved Claude Code managed settings to group-based mode and want to roll back. Is that possible, and do we lose the group setups?**

You can go back, and nothing is lost. On the **Organization settings > Claude Code > Managed settings** page on claude.ai, use the banner at the top, the same one where you clicked **Switch to group-based configurations**, and switch to organization-wide mode.

Your organization-wide configuration then applies again, if you have one. The group configurations, which give each group of members its own server-managed settings, are kept. Group-based mode is an Enterprise plan feature that organizations with HIPAA enabled can't use yet.